Priyanka, a market researcher, has always opened Claude by entering her work email address. Her company then announces that its central login is now compulsory for Claude. A friend at another firm says he still gets to pick between two ways of signing in.

The difference comes from whether each organization requires single sign-on (SSO), a feature of Team plans, Enterprise plans and Claude Console organizations. When SSO is required, users must log in to their Claude or Console accounts with "Continue with SSO." When SSO is set up but not required, users may choose either "Continue with SSO" or "Continue with email," which matches her friend's case.

Priyanka should click "Continue with SSO." If that fails, she might not be correctly assigned to the Anthropic app in her company's Identity Provider, the service that handles company logins.